**A survey analysis from zip file to heatmap**

Survey results that arrive compressed can be opened with unzip, unrar or 7zip, searched with rg (ripgrep) or fd, and queried with sqlite. From there, pandas and numpy handle the tables, scipy, statsmodels or scikit-learn handle the modeling, and seaborn or matplotlib draw the heatmap. Timestamps can go through python-dateutil and pytz, and sympy, mpmath, bc, tqdm and joblib are also on hand. Every item comes pre-installed in the container of the Claude API code execution tool, which can't install more packages at runtime.